**Are the interval and prompt required for `/loop`?**

*I thought Claude Code's `/loop` needed both a time and a task. A coworker just typed it without a time and it ran. What happens when you leave parts out?*

Both arguments in `/loop [interval] [prompt]` are optional. This bundled skill runs a prompt repeatedly while the session stays open, and each omission has a defined fallback.

Leave out the interval and Claude self-paces, choosing the gap between iterations itself. Leave out the prompt and Claude runs the built-in maintenance prompt or your `loop.md`.

```
/loop check if the deploy finished
/loop 5m
```

The first line is self-paced, as your coworker saw. The second sets an interval and relies on the maintenance prompt or `loop.md`.